**Two records of one act: the attestation and the Activity Feed entry**

When a person attests to a security control on the Security posture page in claude.ai, stating how the organization stands on that control, the act can leave two traces. They follow different rules.

The first trace is the attestation. Anthropic stores only the latest one per control, in two parts. The fields are the structured data, including the account of the person who attested. The comment is the written answer saved with it, given in reply to a question that the page can ask during attestation.

The second trace is a record of who attested, which the Activity Feed can hold separately. The comment is never part of it.

Storage of the attestation ends in two ways: someone clears it, or Anthropic deletes it along with the organization. An end date is not a third way. An attestation that reaches its end date or ends automatically keeps both its fields and its comment. Clearing also has a caveat: if an error occurs while an attestation is being cleared or replaced, the comment might stay stored.

The Activity Feed record outlasts these events. Clearing the attestation does not delete it, and neither does replacing the attestation or deleting the organization.

Account deletion shows the split most clearly. Once the attesting person's account is deleted, the fields are kept without that account, and the comment is kept. Any Activity Feed record of who attested is left in place. The attestation can therefore stop naming its author's account while the feed still records who attested, and the feed can go on recording who attested after the written answer has been cleared.